Someone who wants Claude's help with a referral program or an affiliate program can look in the Claude marketplace for a plugin made for that purpose. It covers both building new programs and managing them, and the programs in question are ones that run on GrowSurf. The plugin carries the same name, GrowSurf, and its marketplace page has an "Add to Claude" link.